**Planning brief: what to ask the network team, and what to do once they finish**

An MCP tunnel stack in Claude Enterprise can reach Anthropic through your network's HTTP forward proxy, which is separate from the stack's own proxy, `mcp-proxy`. The network team configures the forward proxy, so send them a clear request.

**What to request**

- The forward proxy settings that the tunnel stack requires.
- No time limit and no size limit on the connection. This holds for every forward proxy.
- For a stack that already runs, a direct route to Anthropic that stays open until the tunnel client's `doctor` command confirms that the client goes through the proxy. A client that lacks the proxy's address connects directly and passes the usual connection checks, then disconnects when that route is closed.

**Where to resume**

Read from the top and take the first row that describes the install.

| Situation | Action |
| --- | --- |
| Setup failed | Run setup again. |
| New install begun with the steps to add a cluster or host | Pick up those steps where you stopped. |
| Any other new install | Follow the Helm or Docker Compose setup from its start, or from where you stopped. |
| Running stack | Apply the change. |

The two new-install rows finish in their own procedures. A failed setup and a running stack continue with revoking any setup token and running `doctor`.

**When to go back to the network team**

One `auth` line starting with `FAIL` in the `doctor` output isn't yet a reason. A deployment at Anthropic can cause a brief failure, so rerun the command. A second failure means checking the proxy's address and settings and looking up the message among the tunnel client errors.